A support lead is writing an internal help article for engineers who report that a plugin's automation went silent after they installed a second plugin of the same name from another marketplace. She wants to give them exact words to look for.

In Claude Code v2.1.296 or later, the **Errors** tab of `/plugin` shows a note for the copy whose hooks were left out. Its opening depends on how that plugin supplies its hooks:

* Hooks declared in `hooks/hooks.json`: the note begins `Its hooks.json hooks do not run`
* A hooks module: the note begins `Its hooks module does not load`

Either opening means that another enabled plugin with the same manifest name holds the name, and the note identifies that copy. Her article tells engineers to run `/plugin` in their session, open **Errors**, and match one of the two phrases.